If you want tool calls from a Claude Managed Agents (beta) agent to be able to pause for approval, give the agent toolset the `auto` permission policy as its default. Java code (SDK 2.63.0 or newer) nests three builders for this. The toolset builder receives a default config, the default config receives a permission policy, and the policy object is a `BetaManagedAgentsAutoPolicy` built with no further settings.

```java
var defaults = BetaManagedAgentsAgentToolsetDefaultConfigParams.builder()
    .permissionPolicy(BetaManagedAgentsAutoPolicy.builder().build())
    .build();

var toolset = BetaManagedAgentsAgentToolset20260401Params.builder()
    .defaultConfig(defaults)
    .build();
```